During code review, Oleksandr notices that a colleague's Claude API agent joins whatever path arrives in a note-keeping tool call onto a folder name and opens the result. A path like `../../etc/passwd` would climb straight out of the folder.

This is path traversal, and any backend for the memory tool, `memory_20250818`, should guard against it, because the tool is client-side and the application performs the file operations itself. The Claude Cookbook's Python handler sends every path through one method:

```python
def _resolve(self, path: str) -> Path:
    rel = path.removeprefix("/memories").removeprefix("/") or "."
    resolved = (self.base / rel).resolve()
    if not str(resolved).startswith(str(self.base.resolve())):
        raise ValueError(f"path escapes memory directory: {path}")
    return resolved
```

It strips the `/memories` prefix, resolves the remainder against the base directory `self.base`, and raises an error if the resolved path falls outside it. Production backends should also cap file sizes and total directory size.